Omar runs marketing for a chain of climbing gyms. One member signed up twice, once at the front desk and once online, and now appears as two separate people in HubSpot. Omar wants a single entry instead of two.

The HubSpot CRM API has a merge endpoint for this. The hubspot-api reference in Anthropic's claude-tag-plugins repository lists it as `POST /crm/v3/objects/{type}/merge`, which merges two records. The body carries two fields, `primaryObjectId` and `objectIdToMerge`. For the gym member, `{type}` is `contacts`:

```
POST /crm/v3/objects/contacts/merge
{"primaryObjectId": "<id>", "objectIdToMerge": "<id>"}
```

Merge is one of HubSpot's v3 object endpoints, which have the same shape across object types, so Omar would swap in `companies` to combine two duplicate company records.